**Q: I have a Python-only prototype for tool search. Is that enough for an experimental extension in the MCP Progressive Disclosure WG repo?**

It falls short of the stated expectation. Experimental extensions housed in the MCP Progressive Disclosure Working Group's repository (modelcontextprotocol/progressive-disclosure-wg) SHOULD support at least Python and TypeScript implementations. They should also include two things: end-to-end working demonstrations, and detailed instructions that explain how others can integrate with the extension. The wording is SHOULD, not MUST, but the expectation is clear. To bring your Model Context Protocol prototype in line, add a TypeScript implementation, a demo that runs from start to finish, and an integration guide.